**What review improvements were planned for the Claude Code GitHub Action before 1.0?**

The roadmap grouped them under an item called "Better code review behavior", which had two parts. The first was support for inline comments on specific lines of code. The second was higher quality reviews with more actionable feedback. Code review, in which the action analyzes pull request changes and suggests improvements, is one of the action's listed features, and this item was about improving it. The plan comes from ROADMAP.md in Anthropic's anthropics/claude-code-action repository, written for the beta as the path to `v1.0`, and the item is not struck through there.